Checking whether a regex matches the intended text should happen before the pattern goes into a rule file. One route is an online tester like regex101.com with the Python flavor selected, which fits because hookify patterns use Python regex syntax. The other route runs locally and prints the result of `re.search` for a pattern and a sample string:

```bash
python3 -c "import re; print(re.search(r'your_pattern', 'test text'))"
```

Both options are the advice of writing-hookify-rules, a skill of the hookify plugin in anthropics/claude-plugins-official.